Code that moves from one Claude model to another, or changes its effort level, can't assume that reasoning can still be disabled. On the Claude API, acceptance varies: certain models allow it at certain effort levels, while others reject the setting. This holds for both forms of the option, the one that turns thinking off and the one that turns off only up-front thinking.